A variant in a Claude Platform eval, such as one prompt or model under comparison, can win partly because its outputs happen to suit what the scoring function fails to see. To catch this, pull a handful of outputs scored as wrong and read them. The threshold is roughly one in ten: if apparent grader mistakes exceed that share, repair the grader first and hold off on a full pass. This practice is called spot-checking the failures.